**Choosing how to split Bedrock spend behind Claude apps gateway**

With no extra configuration, AWS attributes all Amazon Bedrock spend from Claude apps gateway to a single IAM principal, because the gateway signs each request as itself: the task role on ECS, or the IRSA role on EKS. Pick a method by the breakdown that you want in AWS billing data.

**You want spend per person.** Use `assume_role` with `session_name: email` on the Bedrock upstream, on a gateway running Claude Code v2.1.281 or later. You need a second IAM role, in the same AWS account or another one, that carries the Bedrock permissions and trusts the gateway's principal, and that principal needs `sts:AssumeRole` on it. The gateway assumes this role hourly for each developer, using their email as the session name, so their traffic appears as `arn:aws:sts::<account>:assumed-role/<role>/<email>`. The breakdown is visible through a billing export that includes IAM principal data (IAM principal cost allocation).

**You want spend per team.** Use Bedrock application inference profiles, one for each combination of team and model. Tag every profile with its team and activate the tag as a cost allocation tag; AWS billing groups spend by that tag. The role that signs the upstream's requests must be allowed to invoke the `application-inference-profile/*` ARNs.

**You want both.** The methods combine, and the detail to watch is which role signs. Without `assume_role`, the signer is the gateway's principal. With it, the assumed role signs every Bedrock call on that upstream, including the free `CountTokens` call that the gateway makes for spend metering. The profile permission then belongs on the assumed role, and the gateway's own principal needs a Bedrock policy only if some upstream runs without `assume_role`.